**Reading the state of `/mnt/memory/` after an interrupted session**

A store directory still sitting in `/mnt/memory/` after a self-hosted Claude Managed Agents worker has exited points to a worker killed before teardown. Any edits in it that hadn't synced are lost, and it needs removing before another session attaches that store, because an occupied path gets the work item refused. Had the worker been cancelled instead, it would have uploaded the changed files and cleared the directory, leaving out only the final sync. Both behaviors belong to `EnvironmentWorker` in the Python, TypeScript and Go SDKs.